**Do self-hosted sandbox memory directories need a bind mount?**

Every memory's lasting copy lives in its memory store, so you can skip bind-mounting memory directories from a sandbox to the host. What the sandbox image does need is `/mnt/memory` in writable form, since the worker creates each store's directory there. This guidance applies to self-hosted Claude Managed Agents (beta on the Claude API) when each session gets a sandbox of its own, an arrangement known as the sandbox-per-session pattern.